An `agent.message` event from Claude's Managed Agents is not a place to look for references back to your search results. Those results are `search_result` blocks, each with a source, a title and text content, delivered in tool results. An application may set `citations.enabled` to `true` on all of them, as it should in Managed Agents, and the event still includes no citations.